Of the two Google Cloud offerings for Claude Code, only one provides the Advisor: Google Cloud (Anthropic managed), from Claude Code v2.1.300 onward, with the caveat that this deprecated feature turns off starting in January 2027. The Anthropic managed offering runs fast mode with Fable 5.2 and with Opus 5.5 and later. It does not provide GitHub Actions, Channels, `/import`, `/design-sync`, server-managed settings, the analytics dashboard, or the features that depend on signing in with a claude.ai subscription.